**`$.theme.set` and the `Backdrop` render hook for a shader backdrop**

In a Claude Code mod's JavaScript hooks file, `$.theme.set` called from `session.start` registers a backdrop under a scene name you choose. A `ui.render` hook for the `Backdrop` component then draws it. That hook runs for every mod's backdrop, so it calls `next(e)` unless both the plugin name and the scene match. For its own scene, it takes `Shader` and `Svg` from `$.ui.resolve(e)`. This works in the Desktop app's Code tab with Claude Code v2.1.326 or later. `STILL` holds SVG markup and `warm` is a number.

```javascript
on('session.start', async ($, e, next) => {
  await $.theme.set({ backdrop: { scene: 'glow' }, overrideColorScheme: 'dark' })
  return next(e)
})

on('ui.render', { component: 'Backdrop' }, async ($, e, next) => {
  if (e.props.plugin !== $.plugin.name || e.props.scene !== 'glow') return next(e)
  const { Shader, Svg } = $.ui.resolve(e)
  return Shader({
    module: './glow.ts',
    values: { warm },
    children: [Svg({ source: STILL, alt: 'A dark blue background' })],
  })
})
```